Saving a federation issuer or rule successfully does not end the checking on Claude Platform. Anthropic examines an issuer or rule when it is created or updated, and it verifies each incoming identity provider JWT later, at the moment a workload exchanges it for a short-lived access token. The constraints used at these two moments, covering things such as resource names, URLs, signing algorithms and claims, are the validation rules of Workload Identity Federation (WIF).